Short replies like "Combine 11 and 12", "Keep 1,4,7,9" or "Remove 3 (duplicates 1)" let a user narrow a numbered brainstorm down to the points a document section should contain. Claude offers these as examples and asks for a brief reason with the choices, since the reasons help it learn what the user prioritizes for later sections. This keep, remove or combine exchange is the Curation step in Stage 2 of the doc-coauthoring skill, found in Anthropic's anthropics/skills repository on GitHub.